**Why would I add a `fallbacks` parameter to Claude Fable 5.2 calls before I've seen a single refusal?**

Because nothing steps in on a refusal unless you asked for it in the request. Refusal fallbacks on the Claude API are opt-in: a refused request sent without them simply stops. A fallback is another model that can take over the refused request.

For that reason, new code targeting Claude Fable 5.2 (`claude-fable-5-2`) should include the server-side `fallbacks` parameter by default, from the first version you write. The parameter is in beta. It goes on the beta messages call together with the beta header `server-side-fallback-2026-07-01`. Java developers set both on the beta `MessageCreateParams.builder()` with `.fallbacksDefault()` and `.addBeta(AnthropicBeta.SERVER_SIDE_FALLBACK_2026_07_01)`.